MagicSchool's platform, an AI copilot for K-12 educators and students that uses Claude, can generate over a dozen artifacts from simple prompting by teachers. An artifact here is a piece of teaching or administrative material. Anthropic's case study of the company describes the range as running from curriculum plans and quizzes to behavior support plans and report card comments.